After finding that her pet-grooming salon's booking bot rebuilt its system prompt on every request, a developer ships a fix: one constant prompt, with updates only appended at the end. Chats that began before the deploy start failing.

For Claude models with preserved thinking, such as Claude Haiku 5.5, a release that alters `system` or `tools` is a change inside conversations already running. Even a fix that makes code append-only can be one. Thinking produced after the old version can become invalid, fail the Claude API's prefix check, and draw a 400 error.

Give the updated `system` and `tools` to new conversations. Running ones keep the values of their last successful request. When a release removes a tool or changes an instruction for safety, running conversations need it too: append a system message, with a `tool_removal` block and the applicable beta header if a tool is going away.